**Same Claude model, but cheaper and quicker. Possible?**

Yes, through the effort setting on the Claude Platform. Effort exchanges intelligence for latency and cost inside one model, so you can shift that balance without moving to another Claude model.

Lowering it is a tradeoff and can cost you quality. Anthropic ran 134 repository coding tasks on Claude Managed Agents from October 21 to 23, 2026. Claude Opus 5.5 at `medium`, its default, passed 72.1% of attempts at $4.78 per attempt. At `low`, it passed 63.0% at $1.84 per attempt. Lower effort is the thing to try when costs are too high and your current quality is fine.